**Finding out why a prompt missed the cache**

Arjun, a platform engineer at an e-learning company, expected his bulk Claude requests to reuse a cached prompt from an earlier request, but they don't seem to. He has spent a morning comparing request bodies line by line to find the difference.

The Message Batches API (beta endpoint `POST /v1/messages/batches`) supports request-level diagnostics through the optional `diagnostics` parameter in a request's `params`. Arjun supplies `previous_message_id`, replacing the placeholder with the ID of the earlier message he wants to compare against:

```json
{"diagnostics": {"previous_message_id": "PRIOR_MESSAGE_ID"}}
```

The response then includes `diagnostics.cache_miss_reason`, which explains any prompt-cache divergence from that prior request. He reads that field in the result, keeping in mind that a batch can take up to 24 hours to complete.